**Q: We never configured an encryption key on self-hosted Claude Managed Agents 0.14.0. Is it still optional?**

Not after you upgrade. Coming from 0.14.0 or earlier, your server requires an encryption key before it will start. Provide it through `CMA_STORE__CREDENTIALS_ENCRYPTION_KEY`, which is one of the database settings.

Because your deployment ran without a key, there's a second step. The credentials already stored won't work on the new release until you run this command after the upgrade:

```bash
cma-server reseal
```

So the order is: set the key ahead of starting the new release, complete the upgrade, then reseal so that the existing stored credentials become usable again.